**`zip -r` for packaging a custom Claude skill**

The `zip -r` command packages a custom skill, a folder holding a `SKILL.md` file of instructions for Claude, into the ZIP file that Claude accepts for upload. On systems where `zip` is available, such as macOS and Linux, run it from the parent folder, meaning the folder that contains the skill directory:

```bash
zip -r my-skill.zip my-skill/
```

Running it there makes `my-skill/` the top level of the archive. With a different ZIP tool, compress the skill folder itself and not the files inside it.